**Annotated commit history: a gateway client adopts `anthropic` Python SDK 1.x**

The project is a small Python package that reaches the Claude API through a proxy and sends PDF documents in beta requests. Its upgrade from 0.x landed as four commits.

**Commit 1: "Take transport and proxy types from `httpx2`."** The SDK's HTTP layer is now `httpx2`, the maintained fork of `httpx`, and the SDK stopped providing its own names for these types. Annotations changed as follows:

| Was | Now |
|---|---|
| `anthropic.Transport` | `httpx2.BaseTransport` |
| `anthropic._types.AsyncTransport` | `httpx2.AsyncBaseTransport` |
| `anthropic.ProxiesTypes`, `anthropic._types.ProxiesDict` | `httpx2.Proxy` |

**Commit 2: "Rename the PDF block type."** Every `BetaBase64PDFBlockParam` became `BetaRequestDocumentBlockParam`, in the import from `anthropic.types.beta` and in each annotation. The two names denote an identical type, so the code that builds document blocks was left alone.

**Commit 3: "Send raw payloads as `content=`."** One helper used the low-level `client.post` method with `bytes` in `body=`. That worked on 0.x and breaks on 1.x, where `body=` means JSON. The diff touches two keywords, since the `cast_to` type also moves to `httpx2`:

```diff
- client.post("/v1/example", body=b"raw payload", cast_to=httpx.Response)
+ client.post("/v1/example", content=b"raw payload", cast_to=httpx2.Response)
```

**Commit 4: "Drop unused prompt constants."** A module still imported `anthropic.HUMAN_PROMPT` and `anthropic.AI_PROMPT` without using them. Version 1.x removed both, and unlike the names in the first two commits they have no replacement. Deleting the import was enough here only because nothing referenced them; code that does use these constants cannot be repaired by a rename.